Users of a camera-gear recommendation site ask about lenses announced in July 2025. The site's developer saw "August 2025" on the specifications for Claude Opus 4.6 and assumed that July products were safely covered.

Claude Opus 4.6 has two dates, and they mean different things. Its training data cutoff is August 2025. Its reliable knowledge cutoff is May 2025, defined as the date through which the model's knowledge is most extensive and reliable. July 2025 comes after the reliable date and before the training date, so it lies outside the period that Claude Opus 4.6 knows best.

May 2025 is the date to plan around. For gear announced later, the developer can include product details in the prompt text. Claude Opus 5.6, the current Opus model, is another option, with a reliable knowledge cutoff of October 2026.